**Q: Which values in Claude Code's HIPAA example settings can developers still extend from their own settings files?**

Three lists merge across scopes: `allowedHttpHookUrls`, `sandbox.excludedCommands`, and `sandbox.filesystem.allowWrite`. Each also takes entries from a developer's own settings, so the HIPAA settings example README in anthropics/claude-code says to treat the managed values as defaults. For hooks, `allowManagedHooksOnly` is what decides which ones run.

The README gives a concrete risk: a developer who widens `allowWrite` to their home directory lets a sandboxed command write shell startup files. Its optional fix is to add files such as `~/.bashrc`, `~/.profile`, and `~/.zshrc` to `sandbox.filesystem.denyWrite`, with a matching `Edit` rule for each in `permissions.deny`. On Linux and WSL2, create each listed path before deploying, and give shell files real content.